Beta status doesn't settle the choice for a developer adding server-written summaries to a Claude API application, since both available kinds are in beta. Coverage of use cases does. The kind where the application requests the summary handles more of the common ones than the kind the API triggers at a token threshold. For that reason, begin with compaction on demand and prefer it anywhere it is offered.